An administrator in Claude for Government who has learned to configure product settings for a tenant will find matching settings and matching behavior when configuring a single organization. That consistency comes from the admin portal's Config page, which operates identically at the tenant and organization levels. The two levels share one list of settings, so a setting that appears for the tenant also appears for an organization in that tenant.